# Questions about running Claude Code in an IDE's terminal

**Text in my Cursor terminal shows up as boxes. What is wrong?**
The GPU renderer of the integrated terminal is the likely culprit. The same symptom, which can also appear as smears or incorrect glyphs, occurs in VS Code and Devin Desktop.

**How do I turn that renderer off?**
Either let Claude Code do it with `/terminal-setup`, or edit the editor settings yourself and then reload the window. The setting is `terminal.integrated.gpuAcceleration`, and the value is `"off"`.

**Why does `/scroll-speed` do nothing in my JetBrains IDE?**
In fullscreen rendering, the mode where Claude Code scrolls the conversation itself and doesn't leave that to the terminal, `/scroll-speed` normally raises the number of lines per mouse wheel notch and saves it. The JetBrains IDE terminal is the exception, because Claude Code applies its own scroll handling there.

**Would the environment variable work there?**
No. `CLAUDE_CODE_SCROLL_SPEED` is the other way to set the lines per notch, and it has no effect in the JetBrains IDE terminal either.

**Can I move faster through a long conversation without touching the speed?**
Yes. In fullscreen rendering, each press of `PgUp` or `PgDn` moves half a screen.

**What if I want my terminal's own scrollback?**
Run `/tui default`. It switches Claude Code to the classic renderer, where the terminal's native scrollback is available.